**Q: What's in the Today panel of the morning-plant-pulse dashboard, top to bottom?**

On the Operations Command Center dashboard from the Claude for Manufacturing plugin, Today opens with the `safety:` lines and any safety-flagged diagnosis record. The freshness banner follows and is never a footnote. Next are today's actions, each with issue, impact, next step, owner role, and whether it is a decision, an investigation or an observation. After those come output against plan, OEE with its three components shown separately, downtime ranked both ways (by minutes and by frequency), priced losses, and exceptions with a traced reschedule move per significant exception. The panel ends with "Blocked — safety status unknown," the numbered data-problems table with its count, and "Checked, nothing wrong," which sits outside that count.